**Q: Where can I host the HTTP version of the Managed Agents TypeScript MCP server, and why is `bun.lock` checked into the repo?**

The `managed-agents/mcp-server-typescript` quickstart in anthropics/claude-quickstarts includes a `Dockerfile` for deploying the HTTP path, the one that claude.ai uses as a custom connector, to Fly, Railway, Render or Cloud Run. The lockfile `bun.lock` is committed because the Docker build installs from it with `--frozen-lockfile`. Before putting the server on a network, the README says to set `ALLOWED_AGENT_IDS` to limit which agents the bearer token reaches, and the server will not start on a `HOST` other than `127.0.0.1` until `ALLOWED_HOSTS` is set.